**Q: So the services are out the door. How does the sample deployment orchestrator in plugin-dev go about confirming that the release actually worked?**

It runs a Verification phase, which comes directly after Execution and is the fourth of its five phases. In the example deployment-orchestrator agent of the sample `enterprise-devops` plugin, found in the plugin-structure skill of Anthropic's plugin-dev plugin, Verification consists of four tasks. The agent runs smoke tests, validates service integration, checks performance metrics and confirms deployment success. These checks come on top of the health monitoring that the agent performs after each stage during Execution. One more phase, Rollback, is listed after Verification and is run only if needed.